**Q: Odd one. The same `always_awake` payload went through on channel A and got a 400 on channel B, and I'm told neither channel offers that mode. Bug?**

Probably not, so check what each channel stores. The Claude Tag API (beta, Claude Enterprise organizations only) makes an exception to its availability check: a channel that already stores `always_awake` or `thread` isn't refused for availability when you send that same reply mode again, even if the mode isn't available there. If channel A already held `always_awake`, that explains the success.

Channel B shows the ordinary rule. Where the mode is unavailable and isn't already stored, the request returns `400`. `always_awake`, which acts as `automatic` does but doesn't stop reading the channel on its own, might not be available in a given Slack channel.